**Do I have to stitch streamed chunks together myself?**

*I've been streaming from Claude in Ruby and was about to write code that glues all the little pieces into one response object. Before I do that, is there something built in?*

There is. The stream returned by `client.messages.stream` in the Claude API Ruby SDK has an `accumulated_message` helper. It waits until the stream ends and then returns the accumulated message, meaning the message assembled from everything that was streamed.

```ruby
stream = client.messages.stream(
  model: :"claude-opus-5-6",
  max_tokens: 64000,
  messages: [{ role: "user", content: "Write a haiku" }]
)

message = stream.accumulated_message
```

Because the call waits for the end, put any live text display through `stream.text` ahead of it.